Why does a Messages API call need something extra to use threshold compaction, the automatic summarizing of older context? The feature is still in beta and has not become part of the standard Claude API. Experimental features and new model capabilities at that stage are opened up through beta headers, and the one assigned to threshold compaction is `compact-2026-01-12`.